**The red `!` and yellow `?` markers in the MCP Inspector TUI**

These markers appear in the tool list of the MCP Inspector's terminal interface and flag a tool whose schema has a portability problem. A red `!` means the schema uses a construct that a shipping client refuses. A yellow `?` means the construct is handled unevenly. The details pane lists each finding together with a suggested fix.